**Q: We already keep our teams in Okta. Do I have to rebuild all those groups by hand to use role-based permissions in Claude Enterprise?**

You don't. Claude Enterprise offers two ways to get groups: create them manually in Claude, or sync them from your identity provider (IdP) through SCIM. To use groups from Okta, Entra ID, or another provider, SCIM directory sync has to be configured, so confirm that before you begin. The two methods aren't exclusive either. You can run both at once, for instance syncing department groups from Okta while building a group by hand in Claude for the members who should get Cowork. Decide on your approach during preparation, since groups are how custom roles reach members.